An engineer moving into biology has funding, freedom and a blank notebook. Weeks pass, and all she can tell friends is that she wants to do something important with engineered cells.

The scientific-problem-selection skill in Anthropic's Bio-Research plugin describes her position as the trap "Too Few Fixed Parameters." It says that a goal as vague as "I want to do impactful work in cell engineering" leads to paralysis. The resolution rests on the idea that "Constraints engender creativity": she should fix one parameter at a time and let creativity flow from there. The self-check asks whether she has at least one concrete constraint to work with. The same skill warns of the opposite trap, Too Many Fixed Parameters, whose self-check asks whether more than 2 parameters were fixed before starting.